Verifying the meeting number is the remedy for two separate join failures in the Zoom Windows Meeting SDK, as the Zoom plugin's troubleshooting guide lists them. An invalid meeting number comes back as code 8, `MEETING_FAIL_MEETING_NOT_EXIST`, and an invalid meeting session comes back as code 5, `MEETING_FAIL_SESSION_ERR`. When the password is the wrong value instead, the thing to recheck is that password, and the error to expect is code 4, whose enum name is `MEETING_FAIL_PASSWORD_ERR`.